A pull request for a climbing gym's membership assistant adds a long hand-written Go file that buffers text fragments, pairs them with finished replies and handles cancelled turns. The reviewer wonders whether any of it needs to exist.

In Go it does not. The file reimplements the accumulate-and-reconcile pattern for Claude Managed Agents live previews (incremental text enabled by `event_deltas[]`). The Python, TypeScript and Go SDKs ship an accumulator helper for that pattern, used as one instance per stream connection.

In any other SDK, the pattern is written manually against the generated event types:

1. On `event_start`, create an empty entry for the announced `id`.
2. On `event_delta`, append `delta.content.text` under `(event_id, delta.index)` and render it.
3. On the buffered `agent.message`, match by `id`, discard the preview and render the message.
4. On `span.model_request_end`, close any preview left unreconciled after an error or interruption.